**Q: My code waits for a batch's status to become "completed" or "failed". Which values should it really expect?**

Neither of those exists. In the Claude API's Message Batches API, the `MessageBatch` object reports its state in `processing_status`, which takes one of three values: `"in_progress"`, `"canceling"` or `"ended"`. Have your code look for `"ended"`.

```json
{"processing_status": "in_progress"}
```

Processing ends when every request in the batch has succeeded, errored, been canceled or expired, so `"ended"` by itself does not tell you that the requests went well. For that breakdown, look at the object's `request_counts` field, which tallies the requests by status. Make sure your handling also allows for `"canceling"` as a possible value.